**Q: Some sessions vanished when we restored our database backup, but their volumes are still on the Docker Compose host. Can copying them wait until we're back on the newer release?**

Copy them now. After a rollback of self-hosted Claude Managed Agents on Docker Compose, the next upgrade deletes the volumes of three kinds of sessions: those that were archived, those that were deleted, and those lost in a restore, like yours. Setting `CMA_SANDBOX_WORKSPACE_KEEP=0` won't save them. That setting turns off idle cleanup, which removes files of idle sessions, and the upgrade deletes these volumes even with idle cleanup off. Go through all three groups, copy the volumes whose files you need, and start the upgrade only after that.